When a Claude Code turn is cut short by an API error, for example because a rate limit was hit or authentication failed, a hook can react to that moment. Anthropic introduced a dedicated hook event for this case in the Claude Code 2.1.78 release, and the name of the event is `StopFailure`.